**The PowerShell tool in Claude Code 2.1.143**

The PowerShell tool in Claude Code changed in two ways in version 2.1.143. It became enabled by default on Windows for Bedrock, Vertex and Foundry users, and it began passing `-ExecutionPolicy Bypass`. Each change has its own opt-out. The first line below opts out of the tool being on by default, and the second opts out of the execution policy bypass.

```
CLAUDE_CODE_USE_POWERSHELL_TOOL=0
CLAUDE_CODE_POWERSHELL_RESPECT_EXECUTION_POLICY=1
```